**Test plan: four cases for a client that renders Managed Agents previews**

In Claude Managed Agents (beta), a stream opened with `event_deltas[]=agent.message` emits an `event_start` followed by `event_delta` events that carry text as it is generated. The complete `agent.message` event comes after the model request finishes. A client's test suite should simulate each situation below.

**Case 1: truncated preview.** Feed in an `event_start`, two deltas, and then an `agent.message` with much longer text. The server might shed deltas under load, which leaves the client holding a contiguous prefix with nothing more for that event. Pass condition: the screen ends up showing the full buffered text, and the prefix is never marked final.

**Case 2: late connection.** Send an `agent.message` with no deltas before it. A connection that opens after the model request began gets no deltas for that in-flight event. Pass condition: the message renders without any preview to replace.

**Case 3: tool activity.** Replay a turn in which the agent calls tools. Previews carry assistant text from the single thread being read; tool use, tool results, and MCP results never arrive as previews. Pass condition: the tool display does not wait for deltas.

**Case 4: dropped connection.** Close the stream halfway through a preview. The lost deltas will not come again. Pass condition: the client reopens the stream, lists the history with `GET /v1/sessions/{session_id}/events`, and finds the awaited `agent.message` among the buffered events emitted during the gap.